Naomi manages staff training for a hotel chain, where many trainers record sessions on Zoom. She wants a catalog of what all of them have recorded, with transcripts and some statistics on archived files, without the ability to alter anything.

The scope `recording:read:admin`, described as "View all user recordings", covers this. A scope is a named permission for an app, and this one is among Zoom's classic OAuth scopes listed in `classic-scopes.md`, in the Zoom plugin of Anthropic's `knowledge-work-plugins` repository.

Its associated APIs are Get a meeting transcript, List all recordings, Get meeting recording settings, Get registration questions, List recording registrants, List archived files, and Get archived file statistics. Naomi's developer should note that this list differs from the one for `recording:read`, which views only your own recordings. Get meeting recordings and Get a meeting's archived files appear under `recording:read` but not under `recording:read:admin`.